**The `<a class="claude-button">` element**

`<a class="claude-button">` is the HTML for a Claude button, the sign-in or Linked billing button of Claude Platform OAuth (beta). It goes wherever the button should appear on the page. The element carries the Claude logo as inline SVG, so the button needs no Anthropic host in the page's Content Security Policy. In this sign-in sample, the logo's path data is omitted:

```html
<a class="claude-button" href="/auth/claude">
  <svg xmlns="http://www.w3.org/2000/svg" viewBox="0 0 24 24" width="20" height="20" aria-hidden="true">
    <!-- logo path, fill="#D97757" -->
  </svg>
  Sign in with Claude
</a>
```